For a week, Sanjay has tried to get a panel with buttons to appear beside the Claude Code transcript. He wrote a Markdown instruction file, then a shell script triggered on events, then a small tool server, and none of them put anything on screen.

Each attempt used an extension that works from outside Claude Code. A skill is a `SKILL.md` file of instructions, a settings hook is a shell command, HTTP request, or prompt run on a lifecycle event, and an MCP server gives Claude tools. None of the three can draw in the interface. Among these four kinds of extension, only a mod can. A mod is a plugin of JavaScript or TypeScript functions running inside Claude Code, and it can draw a pane beside the transcript or a band above the prompt, with tabs, buttons, and text fields.